# Decision guide: which key controls this part of Claude Desktop on 3P?

Administrators of Claude Desktop on 3P (third-party) can match a goal to a managed-configuration key with the questions below. All of these keys are in the Capabilities category. A key described as badged has the "Admin Console" badge, which means that it also works with Admin Console deployments.

**Is the question about a whole area of the app?** Use `chatTabEnabled` for Allow Chat and `isClaudeCodeForDesktopEnabled` for Allow Code. The setting named "Allow tasks" is `coworkTabEnabled`, even though the identifier doesn't contain the word tasks. Desktop home is `desktopHome`. All four are badged.

**Is it about a kind of session or how Code runs?** Three badged keys apply: `disableDesktopLocalSessions` (Disable local Code sessions), `iosSimulatorEnabled` (Allow the iOS Simulator) and `claudeCodeProcessWrapperEnabled` (Use Claude Code's corporate launcher). Two more have no badge: `disableWslSessions` (Block WSL sessions) and `codeModeWithSandboxEnabled` (Allow Code Mode where the sandbox is required).

**Is it about permission modes?** For Auto mode, `autoModeEnabled` is Allow Auto mode, `autoModeClassifierModel` is Auto mode classifier model, and `autoModeRules` is Auto mode rules. For the other modes, look at `disableBypassPermissionsMode` (Disable bypass permissions mode) and `skipApprovalsEnabled` (Allow "Skip all approvals" mode). All five are badged.

**What if the key has no badge?** The standard routes are an MDM profile, the local configuration file and a bootstrap server response. They apply to every key unless a label in its entry says otherwise.